Three times this month Grace has removed Claude from her company's #leadership channel in Slack, and three times someone has invited it back.

Claude Tag, the Claude app in Slack, has a switch that outlasts invitations. Under **Claude's access > Channels**, Grace opens the channel's page and turns off **Enable Claude Tag in this channel** at the top of its **General** tab. For an entire workspace, the matching switch is **Enable Claude Tag in this workspace**. Only an Owner or a Claude Tag admin can change either one.

Claude then stops responding there even if someone invites it back. A person who @-mentions it gets a disabled notice instead of a reply, except in a Slack Connect channel, where Claude posts no notice. These switches aren't offered when the **Slack** page's **General** tab shows **Respond in channels**, which means the organization has a single on-or-off switch.